**Go: do I need a separate client type for Claude on Bedrock?**

*I expected some dedicated Bedrock client constructor in Anthropic's Go SDK. How do I actually set it up and call a US regional model?*

You use `anthropic.NewClient` and pass it an option from the `github.com/anthropics/anthropic-sdk-go/bedrock` package. `bedrock.WithLoadDefaultConfig` relies on the default AWS credential provider chain. A `us.` prefix in `Model` then selects the US regional endpoint (CRIS) on Amazon Bedrock's `bedrock-runtime`:

```go
import (
	"context"

	"github.com/anthropics/anthropic-sdk-go"
	"github.com/anthropics/anthropic-sdk-go/bedrock"
)
// ...
	client := anthropic.NewClient(
		bedrock.WithLoadDefaultConfig(context.Background()),
	)

	message, _ := client.Messages.New(context.Background(), anthropic.MessageNewParams{
		Model:     "us.anthropic.claude-opus-4-6-v1",
		MaxTokens: 256,
		Messages: []anthropic.MessageParam{
			anthropic.NewUserMessage(anthropic.NewTextBlock("Hello, world")),
		},
	})
```

Claude Opus 4.6 doesn't support API version `2026-10-21` on Bedrock, and the latest SDK sends it by default, so pin an SDK version that predates it.